**The `session.thread_status_*` events of Claude Managed Agents**

`session.thread_status_running`, `session.thread_status_idle` and `session.thread_status_terminated` describe the state of a session thread in Claude Managed Agents (beta):

- `session.thread_status_running`: the thread started activity.
- `session.thread_status_idle`: the thread's agent is awaiting input, and `stop_reason` explains why it stopped.
- `session.thread_status_terminated`: the thread accepts no further input. Example causes are archiving, an unrecoverable error, or, for an advisor thread, the end of its consultation.